A dental practice manager invited a new receptionist to the practice's Claude Team plan the week before the receptionist went on leave. Nearly a month later, the receptionist is back and says the email invitation no longer works. Invitations on Claude Team and Enterprise plans expire after 21 days, so this one has lapsed.

The manager can send the same invite again. Member management is open to Admins and above, and the steps are short:

1. Open Organization settings > Members.
2. Click the "Pending" tab.
3. Find the receptionist in the list and choose the option to resend the invite.

The same route works on an Enterprise plan for any person whose invitation ran out before they accepted it.